**What permissions should the API key I put in a vault have?**

*First time building with Claude Managed Agents, and the quickest option is my personal admin key.*

Give it only the permissions the agent's job requires. In Managed Agents (beta), an `environment_variable` credential hides the key's value behind an opaque placeholder, but the real key is still substituted into the agent's outbound requests. The agent can therefore do anything the key allows. A key with more permissions than necessary increases the potential damage if the agent behaves unexpectedly. An agent that only reads records, for instance, has no use for a key that can also delete them. Limiting `allowed_hosts` and `injection_location` narrows where the key is sent, while the key's own scope determines what those requests can do.